A Deny on `aws-external-anthropic:CreateBatchInference` and `aws-external-anthropic:CreateFile` blocks creation only. On Claude Platform on AWS, the IAM actions for getting, listing and deleting files, and for getting, listing, canceling and deleting batches, are separate, and each remains undenied unless the Deny statement lists it too. For example, a principal that also has `AnthropicInferenceAccess` still holds `GetFile` through that policy's `Get*` wildcard, and `GetFile` authorizes both reading file metadata and downloading file content.